**I sent a dozen new repos to a Bundle and the Claude Tag API rejected the request, saying that an entry names nothing Claude's GitHub App reaches. How do I find the bad ones?**

Read `error.details.repositories`, which lists each offending entry. The code is `repository_not_available`, with status `400`, and the full message is:

```text
an entry names nothing that Claude's GitHub App reaches in a GitHub organization connected in claude.ai; `details.repositories` lists each one
```

It means that an added entry names nothing that the App reaches in a connected GitHub organization. Check every listed entry against two things: the GitHub connection in claude.ai and the App's installation. The Claude Tag API is a beta for Claude Enterprise organizations only.